`resources.github_repository.checkout.commit` is a nested attribute of the `anthropic_beta_deployment` resource in the Anthropic Terraform provider, which is in public beta. It has exactly one attribute, `sha`, an optional String that holds the full commit SHA to check out. The attribute belongs to the `checkout` setting of a GitHub repository that the deployment mounts in its container, and it sits beside `branch`, which selects by branch name.

```terraform
checkout = {
  commit = { sha = "<full commit SHA>" }
}
```